**Is the 300k output limit simply a perk of the newest, priciest Claude models?**

No, it goes by a specific list. Output of up to 300k tokens is supported for Claude Opus 5.5, Opus 5, Opus 4.8, Opus 4.7 and Opus 4.6, for Claude Sonnet 5.5, Sonnet 5 and Sonnet 4.6, and for Claude Haiku 5.5. Claude Fable 5, at $10 / $50 per million tokens, is not named in that list.

Two more conditions apply. The request has to go through the Message Batches API, and it needs the beta header `output-300k-2026-03-24`. On the synchronous Messages API, Claude Fable 5 and Claude Haiku 5.5 both have a 128K max output.